**`jwks.type` determines how a key rotation failure ends**

`jwks.type` is the issuer setting in Claude Platform's Workload Identity Federation (WIF) that says where Anthropic gets the JWKS, the public keys that verify the identity provider's JWTs. It also governs what happens after the provider rotates its signing key. With `discovery` or `explicit_url`, Anthropic caches the fetched keys, so tokens signed with the new key might be rejected with a signature error for up to 1 minute while that cache refreshes. With `inline`, no automatic refresh exists, and every exchange keeps failing until you update the issuer configuration with the new JWKS.